A hobbyist building a campaign manager for tabletop role-playing games made the "let Claude in" control an ordinary hyperlink, and all of the site's pages can be embedded in other websites so that players can share maps.

Both choices need to change on one page: the permission screen, where a person allows an OAuth client such as Claude to access their account. When a connector supports signing in with Claude, a beta service, its authorization server protects that screen as follows. The allow button is a `POST` form covered by the site's cross-site request forgery (CSRF) protection, with a token tied to the session. Other sites aren't allowed to show the screen in a frame. These protections help make sure that the account the game master sees on the screen is the account that ends up connected.